**Sales-assisted Claude Enterprise plans: changing the seat allocation**

Sales-assisted Claude Enterprise plans handle changes to the seat allocation, such as removing seats, through the organization's account manager. The organization contacts its account manager to discuss the change. Self-serve Enterprise plans work differently: there, seats cannot be removed during the annual term and reductions take effect only at renewal.